**Q: I've used `tool_addition` for brand-new tools without trouble. Why is there no equivalent for redefining an existing one?**

Under the `mid-conversation-tool-changes-2026-07-01` beta, `tool_addition` works by reference: it points to a tool rather than carrying a definition, so it can't say "same name, different description". A connector that returns a changed tool list on reconnect hits the same limit. Editing `tools` directly isn't a fix on Claude models with preserved thinking, since each thinking block's signature records the tool set and a change invalidates later reasoning. The `inline-tools-2026-09-15` beta closes the gap where it is available, by letting you send the changed definition by value. Without it, the recommendation is to freeze each tool's text for the conversation.